`sandbox.filesystem.ask` in Claude Code (v2.1.354 or later) can mix string and object entries in one array. In user settings, `~/.claude/settings.json`, this example blocks sandboxed commands from accessing `~/Notes` and from writing to `~/Reports` until you allow each path:

```json
{
  "sandbox": {
    "filesystem": {
      "ask": [
        "~/Notes",
        { "path": "~/Reports", "access": "write", "yesLasts": "session" }
      ]
    }
  }
}
```

The `"yesLasts": "session"` field means the `~/Reports` approval can't be saved for later sessions.